You asked the Anthropic CLI (`ant`) for ten session events with `--max-items 10`, or for selected fields with `--transform`, or for unquoted strings with `-r`, and at the terminal none of it took effect. The likely explanation is that the output went to the interactive TUI. On lists and streams that view pays no attention to those three flags. Its name is `explore`, and for a list you avoid it by passing `--format json`:

```sh
ant beta:sessions:events list --session-id session_01... --max-items 10 --format json
```